**Two sets of managed settings on the same Mac**

A school district's IT lead, Tomasz, had pushed some Claude Desktop settings to whole computers and others, such as how long sessions are kept, to individual staff accounts. He was about to approve an update for every Mac.

That split stopped working in Claude Desktop v6.6395.0 (2026-11-17). In a breaking change, the app on macOS began ignoring a user-level configuration profile wherever a machine (computer-level) profile exists. On Tomasz's Macs, only the machine profile would count.

The order of work matters. Before updating, an administrator should move every setting that is still needed, including retention periods, from the user-level profile to the machine profile. After the update, the diagnostic report lists the settings that were lost, so Tomasz can read it on an updated Mac and see whether he missed any.